Some models do not let a request specify an inference geo. To isolate their usage in the Claude API's legacy Messages usage report, `GET /v1/organizations/usage_report/messages`, pass `not_available` in the `inference_geos[]` filter. The other two values are `"global"` and `"us"`, taken from the request's parameter if one was set and from the workspace's `default_inference_geo` if not. When the report is grouped by inference geo, these three values appear in the `inference_geo` response field.

```bash
curl -G https://api.anthropic.com/v1/organizations/usage_report/messages \
    -H 'anthropic-version: 2026-10-21' \
    -H "Authorization: Bearer $ANTHROPIC_API_KEY" \
    -d 'starting_at=2025-08-01T00:00:00Z' \
    -d 'inference_geos[]=not_available'
```